**One prompt, too many jobs in a row**

Mei, an analyst at a small retailer, writes one long instruction asking a model to find the figures in a weekly memo, put them in the same units, order them and lay them out neatly. Each of those jobs needs the output of the one before it.

That shape matches prompt chaining, one of three patterns in the Claude Cookbook notebook "Basic workflows" that Anthropic published on December 19, 2024. Prompt chaining decomposes a task into sequential subtasks, and every step builds on the previous results. The notebook's own example is close to Mei's work: structured data extraction and formatting, where raw text is progressively turned into a formatted table.

Mei would write one prompt per job and pass each answer to the next prompt. The extra calls trade cost or latency for potentially better results, and the notebook's Python code is a sample rather than production code.